**`agent.thinking`: a signal without text**

`agent.thinking` events tell a client that thinking is progressing in a Claude Managed Agents session. They carry no thinking content, so the reasoning text cannot be extracted from them. The events relate to extended thinking, a built-in session feature that is on by default. They suit a status indicator in an interface, but not a transcript of what the agent reasoned.